**Two requests editing the same storage setting**

When one request alters a Workspace's storage setting on the Claude API while a second request is still working on that setting, the second one does not overwrite it. The caller should read the Workspace, decide whether the change is still needed, and resend the update if so. On the beta Update Workspace endpoint, this collision arrives as HTTP status 409 with `storage_changed_concurrently` in `error.details.error_code`.